**Pre-launch checklist: can your curl client unblock a Claude Managed Agents session?**

Before shipping a shell client for Claude Managed Agents (beta), confirm each item. The commands share these headers:

```bash
HEADERS=(
  -H "Content-Type: application/json"
  -H "x-api-key: $ANTHROPIC_API_KEY"
  -H "anthropic-version: 2026-10-21"
  -H "anthropic-beta: managed-agents-2026-04-01"
)
```

1. **The client keeps working on `requires_action`.** This value says that the session is waiting for the client and that the agent has more to do. A client that exits here leaves the session waiting. The reply is either a tool confirmation or a custom tool's output.

2. **The client can refuse a paused call.** A paused call is a tool-use event with `"evaluated_permission": "ask"`. This request rejects the one whose `id` is `sevt_abc123`, and it is the answer to give when nobody is watching the run:

```bash
curl -X POST https://api.anthropic.com/v1/sessions/$SESSION_ID/events \
  "${HEADERS[@]}" \
  -d '{"events": [{"type": "user.tool_confirmation", "tool_use_id": "sevt_abc123", "result": "deny"}]}'
```

3. **Every custom tool has an implementation in your code.** Running a custom tool is the developer's job. An agent that declares a `run_linter` tool needs a client that can run the linter once the agent calls it and the call is allowed.

4. **The client reports what the tool returned.** The output goes in a `content` array, and the ID field on this event is named `custom_tool_use_id`:

```bash
curl -X POST https://api.anthropic.com/v1/sessions/$SESSION_ID/events \
  "${HEADERS[@]}" \
  -d '{
    "events": [
      {
        "type": "user.custom_tool_result",
        "custom_tool_use_id": "sevt_abc123",
        "content": [{ "type": "text", "text": "No linting errors found." }]
      }
    ]
  }'
```